**Blurring, replacing or removing a background in Zoom web video**

Not every device supports virtual backgrounds, so an app built on the Zoom Video SDK for Web should always begin with a support check, as the Zoom plugin for Claude directs. Once `stream.isSupportVirtualBackground()` passes, a single method handles all three actions, depending on its argument:

```javascript
if (stream.isSupportVirtualBackground()) {
  // Blur background
  await stream.updateVirtualBackgroundImage('blur');

  // Custom image background
  await stream.updateVirtualBackgroundImage('https://example.com/bg.jpg');

  // Remove virtual background
  await stream.updateVirtualBackgroundImage(undefined);
}
```

Here `stream` comes from `client.getMediaStream()`, and the method doing the work is `updateVirtualBackgroundImage()`.